**I want one deployment target where both my Messages API code and my Managed Agents sessions get tool runner support. What are my options?**

You have two: the Claude API and Claude Platform on AWS. On each of them, the tool runner (the SDK helper that executes your tools when Claude calls them) is supported with the Messages API and with Managed Agents, for all models. Both combinations are in beta.

The helper's job differs between the two APIs. With the Messages API, the tool runner handles the agentic loop, including the request/response cycle and conversation state. With Managed Agents, the Python, TypeScript and Go SDKs have a session tool runner that runs your tools for a session's custom tool calls, while the session itself runs the agent loop.